Application state, in SEP-2567 (a Model Context Protocol proposal created on 2026-03-11), is one of the things that attached to an MCP session's lifetime. Its canonical example is a shopping cart that exists implicitly per session across this sequence of calls:

```
add_item()
add_item()
checkout()
```

The category extends to any stateful workflow. A Playwright browser instance, a database transaction and an open file descriptor are further examples.